The style guide has vanished from an editorial team's shared Claude project, and a second project is no longer visible to half the staff. The managing editor wants to know what happened and when.

Claude Enterprise audit logs record both kinds of change. On the `chat_project` entity the events are `project_created`, `project_renamed`, `project_deleted` and `project_visibility_changed`, the last with `updated_privacy` giving the new visibility. On the `chat_project_document` entity, which is a document in a project's knowledge base, the events are `project_document_created` and `project_document_deleted`.

She looks for `project_document_deleted` for the guide and `project_visibility_changed` for the hidden project. Projects appear by unique identifier, without titles or content. Exports don't include the new version of projects (beta), which the Compliance API activity feed records under the same events.